**I've been around a while: when Claude reasons too long, I give `thinking` a budget or turn it off. Still safe on newer models?**

Not without checking first. Some current Claude models reject a disabled or budgeted `thinking` configuration with a 400 error, so look up the target model's thinking support before you change anything in `thinking`.

The tool for shortening reasoning on the Claude API is the effort parameter, `output_config.effort`, on models that expose it. Use only the effort levels that the model accepts with the `thinking` setting your code sends. Effort trades capability for cost, so test each level against your evaluation set. Don't substitute a low `max_tokens` either: the model never sees that cap, and reaching it only cuts the response off mid-thought.